An operations lead at a logistics firm, Priya, has been asked to let staff search their work mail and files from Claude by Monday. She needs to know whose help to book. The Microsoft 365 connector for Claude has two prerequisites for work and school accounts, plus one optional step.

First, on Team and Enterprise plans, a Claude organization owner enables the connector for the organization. Free, Pro, Max, and Ultra plans have no such step.

Second, in every tenant and whatever the Claude plan, a Microsoft Entra Global Administrator grants a one-time consent that authorizes the integration.

The optional third step covers write tools, which let Claude send email, manage calendar events, create and update files, and send Teams messages. An Entra administrator consents to the updated permission set, and write tools are enabled for the organization. Members then connect their own accounts.